Campaign-plan, the campaign brief skill in Anthropic's marketing plugin, measures an event or webinar campaign with five success metrics. Registrations show interest generated. Attendance rate shows conversion from registration. Engagement during the event covers questions, polls and chat activity. Post-event conversions are the leads or pipeline that come from attendees. Content repurposing reach is the downstream audience from recordings.